**Letting a video agent pause for a render**

Priya's video-editing agent starts exports that take minutes. With no way to pause, Claude can only check on the export repeatedly or end its turn with nothing to say.

The wait tool, part of async tools on the Claude API, lets Claude wait for the result of a slow custom tool call. Its entry in `tools` has two fixed values: `type` is always `wait_20261101`, and `name` is always `wait`. The smallest valid entry is:

```json
{ "type": "wait_20261101", "name": "wait" }
```

Two more fields are optional. `max_wait_seconds` sets the longest that a single wait can last, and `cache_control` works as it does on any tool. Priya adds the entry on the conversation's first request and keeps it on each later request that sends `tools`. Her application must then answer Claude's `wait` calls.